When the goal is a close match to an existing screenshot or store listing artwork, in a form that can still be edited, the AppScreens plugin for Claude offers `screenshot-reference-match`. The user supplies the reference, and the skill reconstructs it in layers that are native to AppScreens. Copied Inspiration references and Create with Agent are two of the places such a reference can come from.